**What `GET /v1/compliance/apps/chats/generated-files/{claude_gen_file_id}` does and does not return**

The Claude Compliance API endpoint `GET /v1/compliance/apps/chats/generated-files/{claude_gen_file_id}` describes a generated file, meaning a file that the assistant created via tool use. Its response is metadata: fields such as `filename`, `mime_type` and `size_bytes`. The bytes of the file come from a different call. To download them, use the sibling `/content` endpoint.